# Decision Guide: Matching a Request to a Parallel Skill

The Parallel plugin for Claude bundles several skills, each described with the kind of request it is meant for. The form of the request usually points to the right one.

**Does the user want a judgment?** Requests for a yes/no probability, a choice among named options, or a score on an ordered scale belong to `parallel-decide`. This skill produces decisions that are backed by the Parallel CLI (its command-line tool) and grounded in current web evidence.

**Does the user have a list that needs more fields?** When the input is a set of companies, people or products, `parallel-data-enrichment` applies. It performs bulk enrichment by adding web-sourced fields such as CEO names, funding and contact info. The input can be a CSV file or inline data, and the skill supports multi-turn use.

**Did the user explicitly ask for depth?** The description of `parallel-deep-research` restricts it to cases where the user explicitly says 'deep research', 'exhaustive', 'comprehensive report' or 'thorough investigation'. The skill is described as slower and more expensive than `parallel-web-search`, so a request without one of those phrases should not trigger it. Deep research with citations also requires the user to sign in.

**Is it an ordinary lookup?** Searching the web and reading pages through Parallel work without an account, and a plain lookup falls outside the conditions set for `parallel-deep-research`.